# Worked example: triaging a defective takedown notice

Suppose a company's video is removed and the platform forwards a DMCA §512(c)(3) notice. In-house counsel runs `/ip-legal:takedown --respond`, the triage mode of the takedown skill in the ip-legal plugin from Anthropic's claude-for-legal repository.

**Extraction.** Following the skill, Claude records who sent the notice (entity, signer, address and email), which service provider passed it on, what work is claimed, which URLs are accused, and when the takedown or notice happened. It then checks the notice against §512(c)(3) on its face. In this case the statement under penalty of perjury is absent, so the gap is flagged: the skill holds that a defective notice is not a proper notice.

**What the defect means.** The skill names three kinds of defect: a missing §512(c)(3)(A) element, no perjury statement, or a signature from someone without apparent authority. A defect does not necessarily stop the host, which may still act on the notice. It does raise the sender's exposure under §512(f), the misrepresentation liability provision, and it raises the company's leverage.

**The host's conduct.** The company did receive notice and a chance to counter, so §512(g) raises no issue. Had the platform acted without offering that chance, the skill would treat it as a separate matter with the host and not with the sender.

**A possible recommendation.** Only a short clip in the video is disputed, so a license, a credit or a narrower takedown looks achievable. That fits Option C, engaging the sender directly through an outreach letter. The video stays down while the parties talk, and no counter-notice goes out during live discussions. The skill warns that under FRE 408 or its equivalent, settlement communications are protected by their substance and context, and a label does not supply that protection.